**Q: So if I skip a few days of flashcards in the law-student plugin, it won't push me to catch up? It's all on me?**

Yes, that's how it is designed. Enforcing study discipline is one of the things that the flashcards skill in the law-student plugin (Anthropic's claude-for-legal repository) says it does not do. The skill only shows which cards are due, and you decide whether to drill them.

It does come with a warning: missed review days compound. Each card has a next review date, and a card counts as due once that date is today or earlier and its bucket, or progress stage, is not mastered. Cards you skip therefore remain due when you return.